**Q: Context editing, compaction, pruning, subagents: four options for a Claude API agent whose history keeps growing. Which one is for what?**

Match the tool to the goal. If the context window is filling up, context editing clears old tool uses or thinking to make room, though it is not a way to save money. Compaction, a server-side summarize-and-continue step, lowers the bill only in long sessions. Client-side pruning shrinks a finished work phase, but on models that run the preserved-thinking check (which compares the conversation as sent) it invalidates later thinking blocks. Subagents keep bulky intermediate results out of the parent's context altogether.

All four assume a deep loop with large results piling up. A short loop never triggers them, and the extra machinery is pure overhead.